**An `Optional` check or a null check: spotting async paging errors in Java**

How an error shows up during asynchronous listing of Claude API batches depends on the subscription style chosen in the Anthropic Java SDK. Chaining `.onCompleteFuture().whenComplete((unused, error) -> { ... })` after `subscribe(...)` calls for a test of `error != null`. The other style wraps the error in an `Optional`:

```java
CompletableFuture<BatchListPageAsync> pageFuture = client.async().messages().batches().list();

pageFuture.thenAccept(page -> page.autoPager().subscribe(new AsyncStreamResponse.Handler<>() {
    @Override
    public void onNext(MessageBatch batch) {
        System.out.println(batch);
    }

    @Override
    public void onComplete(Optional<Throwable> error) {
        if (error.isPresent()) {
            throw new RuntimeException(error.get());
        } else {
            System.out.println("No more!");
        }
    }
}));
```

That version relies on `AsyncStreamResponse.Handler`.